**Q: Using async tools in Claude Managed Agents. My app showed the user a "request declined" banner, then showed it again on the next idle event. Was the agent refused twice?**

Not necessarily. In a Claude Managed Agents session that uses async tools, later `session.status_idle` events can repeat a refusal. The second event may be the same refusal reported again, so a `refusal` value in an idle event doesn't always mean a new decline.

Detection itself stays the same: a turn is refused when `stop_reason.type` or `stop_details.type` is `refusal`. What needs care is the action you attach to it, such as showing a banner, which shouldn't assume each report is fresh. The script and thread rules for async tools define how these repeats work.